# Decision Guide: Small Groups in the Zoom Meeting SDK or the Zoom Video SDK

A developer who wants to divide participants into small groups faces different work depending on which Zoom SDK the app is built on. The guidance here comes from the breakout-rooms reference in the meeting-sdk skill of the Zoom plugin for Claude, found in the anthropics/knowledge-work-plugins repository.

**If the app uses the Zoom Video SDK**

According to the plugin's reference, the Video SDK does not have native breakout rooms. Its alternative is called "Subsessions", and it leaves three jobs to the developer:

1. Creating separate Video SDK sessions.
2. Moving participants between those sessions programmatically.
3. Implementing the app's own room management logic.

**If the app uses the Zoom Web SDK for meetings**

Breakout rooms are available through `ZoomMtg.BreakoutRoom`, but the reference advises verifying support before creating any. The app calls `getBreakoutRoomOptions` and goes ahead only if the response reports `isSupportBreakoutRoom` as true:

```javascript
ZoomMtg.BreakoutRoom.getBreakoutRoomOptions({
  success: (response) => {
    if (response.result.isSupportBreakoutRoom) {
      // Proceed to create rooms
    }
  }
});
```

**If every participant is about to enter a breakout room**

A Zoom meeting with breakout rooms still has a main session, the original meeting outside the smaller rooms. The reference lists a session timeout among its limitations: when nobody is left in the main session during breakout rooms, it may close once a timeout passes. The remedy is to make sure that at least one participant stays behind. A host who plans to remain in the main session satisfies this. A host who plans to join a breakout room can leave a bot in the main session instead.